Knowing the monthly bill for Claude Code tells a finance analyst at a software firm only half of what he needs. He wants to compare that spending with the work the developers delivered. The on-demand webinar "How to control costs and show ROI for Claude Code on Google Cloud" teaches how to show the return on a Claude Code on Google Cloud investment by connecting usage data to productivity signals. It names three examples of such signals: commits, pull requests and cost per commit. A commit is a recorded change to a codebase, and a pull request is a proposal to merge changes. Cost per commit ties money to output, which is the kind of figure the analyst can set beside the bill.